**The reload changed nothing: what now?**

You refreshed claude.ai's Security posture page and **Attest** still cannot be clicked because of a comment that did not load. Leave the attestation uncleared and take the matter to the Anthropic account team. A useful clue is whether a second member able to attest sees the same thing, because a stored comment that cannot load affects everyone, while a failure on your own load might not. This is the path for a "couldn't be loaded" message that persists.